When a drafted email opens pre-filled in a mail app after a conversation with Claude for Android, the handoff uses the same secure methods that every Android app relies on. Claude works this way with the phone's native apps and with third-party ones, sparing the user from copying and pasting. The two mechanisms behind the connection are the device's standard sharing system and its intent system.